A `web_search_20260318` tool entry needs only `type` and `name` to give `claude-opus-5-6` web search with dynamic filtering, where code filters the results before they enter the context window. This example uses the Python `anthropic` client and the Messages API, and it omits the code execution tool because the API provisions that automatically.

```python
client = anthropic.Anthropic()

response = client.messages.create(
    model="claude-opus-5-6",
    max_tokens=4096,
    messages=[
        {
            "role": "user",
            "content": "Search for the current prices of AAPL and GOOGL, then calculate which has a better P/E ratio.",
        }
    ],
    tools=[{"type": "web_search_20260318", "name": "web_search"}],
)
print(response)
```